Because the invoice comes through Google Cloud, the developer of a crossword app assumes that Google also answers questions about Claude. The app drafts puzzle clues through Claude Models on Google Cloud (Anthropic managed), which is the Claude API run by Anthropic and reached through a Google Cloud project. Today the developer has three questions: one about the model that writes the clues, one about an error the API returned, and one about a rate limit.

All three belong with Anthropic Support. On this offering, Anthropic Support is responsible for Claude itself, and that scope includes models, API errors, and rate limits. The way to reach it is described here:

https://support.claude.com/en/articles/9015913-how-to-get-support

The invoice points to a different team for different topics. Google Cloud Support handles the Google Cloud account, access, and billing.